**Q: Which request parameters from my Claude Opus 4.6 code have to go for Claude Fable 5.2? I set a temperature and a thinking budget.**

Both go. When migrating Messages API code from Claude Opus 4.6 or earlier to Claude Fable 5.2, remove `temperature`, `top_p`, and `top_k`. Also remove the manual extended thinking setting, which has this shape:

```text
thinking: {type: "enabled", budget_tokens: N}
```

That setting returns a 400 error on `claude-fable-5-2`. Choose an effort level in its place. Claude Fable 5.2 always uses adaptive thinking, in which the model determines when and how much to think, and the `effort` parameter controls how deeply. All five effort levels are supported, and the default is `high`.